# Reviewing a draft against the MCP Filesystems Working Group's success criteria

Imagine a draft SEP (specification proposal) brought to the Model Context Protocol (MCP) Filesystems Working Group (WG), which applies filesystem semantics to MCP Resources. The hypothetical draft defines directory listing, create, update and delete, and nothing more. A reviewer comparing it with the group's success criteria would leave these comments.

**Coverage is partial.** Success calls for one or more accepted Extensions Track SEPs that define scoped listing and directory traversal, server-side search, and the supported read, write and metadata semantics, bulk reads included. Search, bulk reads and metadata are missing here. Since several SEPs are allowed, a companion proposal could supply them.

**`seek` is not addressed.** The accepted work has to record what the group concluded about a `seek` operation. Whether the protocol can support one is a question under investigation.

**Concurrent writers are unprotected.** An optimistic concurrency control mechanism must be defined, so that two writers avoid a lost update.

**Errors are untyped.** A set of typed errors is required, for example not found or precondition failed.

**Notifications and caching are ignored.** The work must say how the operations interact with `notifications/resources/updated`, `ttlMs`, `cacheScope` and `lastModified`.

**Approval path.** The design questions above are in scope, so WG consensus decides them. Reaching the specification takes more. If the change is additive, Core Maintainer approval follows the consensus. If it is breaking or fundamental, wider review is needed in addition to both.